**What a classifier definition must and may contain**

Every custom classifier in Claude Approvals (public beta, Team and Enterprise plans) needs four things: `version` as the bare number `1`, a one-line `description` of at most 1,000 characters, a `model`, and a question. The question goes in `prompt`, or, when long, in a neighboring `prompt.md` file of up to 512 KiB. Four keys are optional. `outputs` maps output names to types and values, `inputs` maps names a rule can set, `tools` is a list, and `budget` takes `{ time, cost }`. The file holding these keys is `def.yml`, limited to 64 KiB.